The Marketing plugin ships with /draft-content and other content-production skills, meant as a starting point. They come already structured to write from a campaign brief and to hold to a voice guide. The plugin is optional for the on-brand content workflow in Claude Cowork: if an admin manages plugins and Marketing isn't available yet, skip that step, because the prompt that asks Claude to draft the campaign's content set works without it.